Midway through tagging twelve thousand stock photos, an editor realizes the category list was last year's. The developer hunts for a cancel event to end the job and finds none. In Claude Managed Agents (beta), the job is a workflow run, started by the agent from a dynamic workflow it wrote, and no client-sent event ends a run. Even `user.interrupt` stops only the agent's turn.

Runs are stopped through the agent. The app sends a `user.message` with text along these lines:

```text
Stop your runs. The category list is out of date.
```

A stopped run ends with `result.type: "stopped"`, which the app can show to the editor. Two session states block the message with a 400: `idle` with `requires_action`, where waiting tool calls need answers first (async tools usually excepted), and `idle` with `budget_reached`, until the budget is raised or removed.